**Q: My understanding is that an AI-native team should put Claude Code in auto mode for everything from day one. Correct?**

No. Auto mode, in which Claude applies each change from an approved plan without a per-edit prompt, becomes the default in Claude Academy's AI-native SDLC playbook under two conditions. First, the guardrails have to mature: a tuned `CLAUDE.md`, skills that encode policy, hooks that block unsafe actions, and a test suite Claude can run. Second, the default applies to routine work, which the playbook characterizes as a tight `spec.md`, a small blast radius, and code that the tests already cover. The engineer still iterates on and approves the plan before Claude proceeds.